Every variable meant for a session's Claude Code child process arrives first in the wrapper script when a self-hosted environment (public beta, Team and Enterprise plans) is configured with one. That includes the variables the runner manages and any the server provides. Getting them to the child is the wrapper's job: if it launches the child through a mechanism of its own, it must pass the complete environment along. Handing control to the runner's binary, whose path is in `CLAUDE_RUNNER_CLAUDE_BIN`, with `exec` does this automatically:

```bash
exec "$CLAUDE_RUNNER_CLAUDE_BIN" "$@"
```